**Q: Is switching on the Compliance API enough to unlock Azure-held keys for Claude?**

It's one of several conditions. Setup of customer-managed encryption keys (CMEK) with Azure Key Vault can begin only when all three of these hold for your Anthropic organization:

- CMEK is turned on for the organization.
- The Compliance API is on.
- Anthropic has approved the organization for Access Transparency.

Claude Platform adds a fourth requirement: a workspace that retains data. A new workspace is the better choice, because anything already stored in an existing workspace remains under Anthropic's key and doesn't move to yours.